**Two TRES Finance features driven by org settings rather than API calls**

Organization settings control two cost basis features that Claude cannot operate through the TRES Finance MCP API, according to the tres-cost-basis skill in the TRES Finance plugin for Claude Code. One splits a unified inventory across wallets in two phases and runs internally in the backend; this is the per-wallet reallocation flow. The other tracks short positions, is worked out automatically and offers no direct endpoint for viewing or changing it; this is the loan queue.